Subscribers to a fitness app receive workout recaps written by Claude, and they can't type anything to the model. The app's company has Legacy zero data retention (Legacy ZDR) on Claude Platform, and its developer assumes the recaps can run on models that require data retention (Covered Models) under that arrangement.

The data retention exemption, requested through the Enterprise Frontier Safeguards (beta) application, won't cover the app. Any product for people outside the company counts as **Customer use**, whether or not it is a promptable offering, meaning one where outsiders prompt the model and get open-ended responses.

Timing matters, because the developer can't reverse **Customer use** on her own after the app's organization receives it during the Finish setup step. Before that step, the company should pick a route: accept separate terms, or, having no promptable offering, ask its account team or support.